**Keeping callers from changing fixed state in the Anthropic Ruby SDK**

State that looks fixed should not be changeable through a reference the SDK gave away. To get there, contributors to the Anthropic Ruby SDK `dup` any caller-supplied hash or array before keeping it, freeze their lookup tables and constants, and deep-freeze objects before passing them to user code. The middleware path shows the pattern: the `APIRequest` it passes along is deep-frozen. The helper for that job, named in the repository's CLAUDE.md contributor guide, is `Util.deep_frozen_copy`.